**Getting an isolated Zoom environment with several test users**

A team that wants to test its Zoom integration in isolation, with more than one test user available, may be able to obtain sandbox accounts. According to the Zoom plugin's testing guide (in the partner-built folder of Anthropic's knowledge-work-plugins repository), this route is for ISV partners, who ask for it by getting in touch with Zoom's partnership team. The offering is called the Zoom Developer Sandbox.